**How many terminals does the "fix the records" part of a self-hosted Claude Managed Agents restore need, and what runs in each?**

Two. The corrections happen in the second one, where your client is pointed at the server.

On Kubernetes, the first terminal holds a port forward that you leave running. Here `$server` is the name of your server's Deployment:

```bash
kubectl -n cma-server port-forward --address 127.0.0.1 svc/$server 8400:8400
```

Everything after that happens in the second terminal.

On Docker Compose, the first terminal is where `docker compose` commands belong, including the later one that starts the rest of the stack. Never run `docker compose` in the second terminal, because it would hand your client's variables to the server.